A computational chemist wants to train a predictive model and try it under many different settings. His laptop cannot cope with that much computing, but his institute has a shared cluster and access to a graphics-card machine elsewhere.

Claude Science can send this kind of job to outside compute. Anthropic's product guide lists, among the use cases of its "Analyze" stage, "Parameter sweeps and ML modeling dispatched to SLURM or remote GPU." A parameter sweep repeats a run across a range of settings, ML stands for machine learning, and SLURM is a job scheduler used on shared clusters. The guide names two destinations, so the chemist's sweep could go to the institute's cluster if it runs SLURM, or to the remote GPU.